On her second day maintaining a logistics company's infrastructure code, Mei finds approval settings in three different spots of an agent definition and asks whether each spot has its own vocabulary to learn.

They share one. In the `anthropic_beta_agent` resource of the Anthropic Terraform provider, which defines a Claude Managed Agents agent, a `permission_policy` block has three optional nested attributes: `always_allow`, `always_ask` and `auto`. The same three appear for the `write` tool config, for `agent_toolset_20260401.default_config`, and for custom tools under `tools.custom`. The block controls whether tool calls are auto-approved or require confirmation.

Each option is a nested attribute, so it is written as an object and not as a string:

```terraform
tools = [{
  agent_toolset_20260401 = {
    default_config = { permission_policy = { always_ask = {} } }
  }
}]
```

Mei can read the `write` and custom tool policies the same way.